**Q: What does a finished report from Common Room's roi-attribution skill contain?**

The skill, part of the partner-built Common Room plugin, has Claude open with a `Definition: …` line naming the agreed definition. A headline follows, such as "4 of 25 accounts the rep sequenced in September opened New Business opps afterwards ($130k open pipeline)."

Next is a per-opportunity table: opp, domain, created, stage, amount, label, first touch (rep, action, date) and days from first touch to opp.

A coverage note then states the path used, the slice and what it excludes, and the actions counted (successful only). It also lists domain caveats (multiple domains per company, subsidiaries, job changers, unmatched rows), $0 amounts, bulk-created opportunities and test records.